Sales managers at a furniture wholesaler keep forgetting to kick off the automatic recap when a call begins, even though the feature is turned on. Their developer, Amara, wants the Windows app to begin it for them.

Being enabled and being started are separate states for Smart Summary, Zoom's AI-generated meeting summary feature. The Zoom Meeting SDK for Windows signals the gap between them with `onSmartSummaryStateEnabledButNotStarted`, which hands the app an `IMeetingStartSmartSummaryHandler*`. If `IsForRequest()` is false, the app can start the summary directly with `StartSmartSummary()`. A true value is treated as another user's request to start in the example from the Zoom plugin in Anthropic's knowledge-work-plugins repository.

```cpp
void onSmartSummaryStateEnabledButNotStarted(
    IMeetingStartSmartSummaryHandler* handler) override 
{
    if (handler) {
        if (handler->IsForRequest()) {
            // Request from another user to start
        } else {
            handler->StartSmartSummary();
        }
    }
}
```

Amara also keeps in mind that starting AI Companion features requires host privileges.